**Can my script promote someone to owner in Claude Enterprise?**

*We're automating role changes, and I figured a key with `write:members` could hand out any role, membership admin included.*

That scope doesn't reach so far. In a Claude Enterprise (claude.ai) organization, the Admin API can assign just two roles, `user` and `managed`. The limit is the same whether you set the role while creating an invite or update an existing member's role.

Owner and membership admin are administrative roles, and they are granted in claude.ai organization settings. The restriction also covers the people who already hold them: the Admin API can neither modify nor remove a member with an administrative role. Have your automation skip those members and leave their changes to organization settings.